**Comparison: two sets of AI products named by Botify MCP**

The Claude marketplace listing for the Botify MCP plugin names two sets of four AI products, and it attaches a different claim to each set.

| | First set | Second set |
|---|---|---|
| Products named | ChatGPT, Gemini, Perplexity, Google AI Mode | Meta Muse, Grok Bot, ChatGPT Dots, Claude Duet |
| The listing's claim | Users can see how these products cite their brand | Users can get ready for shopping agents like these |
| Botify feature named | AI Visibility | None named |

ChatGPT and ChatGPT Dots sit in different sets. ChatGPT is one of the products whose brand citations a user views through Botify's AI Visibility, whereas ChatGPT Dots is offered as an example of a shopping agent, alongside Meta Muse, Grok Bot and Claude Duet.

Some of this vocabulary recurs among the plugin's 24 tool names. Google AI Mode is echoed in `google_ai_mode`, one of seven Google-named tools; the other six are `google_ads_keyword_suggestions`, `google_knowledge_graph`, `google_people_also_ask`, `google_serp`, `google_trends` and `google_url_inspection`. AI Visibility is echoed in `ai_visibility_campaigns_list`. That tool is one of eight that stand outside Botify MCP's Google, HTML and batch groups, together with `action_board`, `agentic_catalog_sources`, `ai_gateway`, `botify_config`, `calculator`, `get_credit_usage` and `knowledge`.